# Worked example: studying an economic release with FXMacroData

Suppose an analyst has the FXMacroData plugin for Claude and needs to write a note about an upcoming economic release, including how it relates to earlier publications. Two slash commands and two skills in the plugin match parts of this job.

**Finding out what is due and what has changed.** The analyst begins with `/release-context`. This command reviews scheduled macro releases, and it also reviews recent publication or revision changes. A revision is a later change to a figure that has already been published.

**Keeping track of versions.** Comparing the new release with earlier ones is a listed use of the `research-provenance` skill. In macroeconomic research, that skill preserves evidence about sources, revisions and publication times. It also applies if the analyst reviews forecasts or studies historical availability.

**Researching with evidence.** Release context and macro briefs are two of the purposes given for the `macro-evidence` skill, and the third is comparative currency research. The skill uses FXMacroData tools and explicit source evidence to research macro releases, currency drivers, policy curves and positioning.

**Producing the write-up.** To finish, the analyst runs `/macro-brief`. It builds a sourced macro brief from two inputs: the releases that are available and indicator history.

The order of steps here is only an illustration. The purposes of each command and skill are those stated in the FXMacroData marketplace listing.